From Claude Code v2.1.268 on, only Claude Opus 4.7, Claude Sonnet 4.6, Claude Haiku 4.5 and earlier models get the todo-tracking Task tools by default. On any other model, a Python Claude Agent SDK program that watches for task tool calls sees none until it opts in. One way to opt in is the environment variable `CLAUDE_CODE_ENABLE_TODO_TOOLS`, passed through the `env` argument of `ClaudeAgentOptions`. The todo-monitoring setup below pairs it with a 15-turn limit and automatic approval of file edits.

```python
from claude_agent_sdk import ClaudeAgentOptions

options = ClaudeAgentOptions(
    max_turns=15,
    permission_mode="acceptEdits",
    env={"CLAUDE_CODE_ENABLE_TODO_TOOLS": "1"},
)
```